**Q: For self-hosted sandboxes in Claude Managed Agents, I have to choose from Anthropic's short list of vendors, don't I?**

You don't. A self-hosted sandbox is the environment, under your control, where a Claude Managed Agent executes its tools, and Anthropic's May 19, 2026 announcement said you can bring any sandbox client you want. The sandbox can run on your own infrastructure. The supported providers are offered as a starting point, and the announcement listed four of them: Cloudflare, Daytona, Modal and Vercel. These managed providers handle the compute and isolation for you. The feature was in public beta on the Claude Platform when it was announced.